A data protection officer has been asked to share one past risk assessment as an example. He is torn between the unusually polished one that took a month and an ordinary one from a routine feature launch.

The cold-start-interview skill in the privacy-legal plugin (part of Anthropic's claude-for-legal repository) points to the ordinary one, provided he is happy with it. When it requests a privacy impact assessment (PIA) in Part 4, it asks for one that is representative: "Not a perfect one".

The reason lies in what Claude learns from the document: the team's structure, its tone, how deep the analysis goes, and what the team skips. The structure extracted from that PIA becomes the default output format for the pia-generation skill, so the sample he picks shapes later drafts. He should choose the assessment that looks like his team's normal work and share it when the interview asks.